To keep spoken answers brief, a voice-driven car-maintenance helper attaches a tagged note to the newest user turn, then deletes it with a regex before the next call. Its transcripts look clean, yet the already-sent turn has changed. On Claude Haiku 5.5, a model with preserved thinking, the Claude API checks each `thinking` block against every earlier message, so the reasoning after that turn is lost (`drop_block`) or the request fails (`error`).

This pattern is called injection: a reminder, status line or token count appended to a user turn for one request only, then removed or rebuilt on the next. `prefix_diff.py --scan` searches source code for one form of it, reminder tags stripped with a regex. That is only a lead; the diff of consecutive requests confirms it:

```text
messages[2] (user) content[1] (text) removed: {"text":"<reminder>Answer in one sentenc...
```